**What does `--continue` do on `claude remote-control`?**

It revives a single session after you've stopped the Claude Code Remote Control server. Run it from the directory where the server ran:

```
claude remote-control --continue
```

Only the session that the server originally started with comes back, and the process exits once that session ends. You have roughly four hours from the moment the server stopped to use this flag.

When the directory holds no record of a session, Claude Code looks at the repository's other git worktrees and takes the newest record it finds there. To serve all of your sessions again instead of just one, run `claude remote-control` without the flag.